Building, debugging, environments, evaluations and functions each have a dedicated skill in Claude's plugin for Voiceflow, and one more skill routes tasks to focused skills. That makes six in the claude.com marketplace listing. Building maps to voiceflow-build, diagnosis to voiceflow-debug, environment work to voiceflow-environments, tests and evaluations to voiceflow-evaluations, and function code to voiceflow-functions. The skill that does the routing is named voiceflow, with no suffix.